**Pre-release checklist: an internal dashboard built on the Admin API and the Claude Enterprise Analytics API**

The dashboard shows RBAC groups, per-user spend and API keys. Before it switches from Claude API version `2023-06-01` to `2026-10-21`, confirm each item, because the old response field names won't be returned.

**Access panel (Admin API)**

- [ ] Group responses (create, list, retrieve, update) are read through `role_ids`. No code still reads `roles`.
- [ ] Membership responses (list, add, and removal of a member) are read through `rbac_group_id`, the replacement for `group_id`.
- [ ] Role labels, from list and retrieve calls on RBAC roles, come from `display_name`. The former field was `name`.

**Usage panel (Claude Enterprise Analytics API)**

- [ ] The per-user usage report and the per-user cost report identify people with `actor.email_address`. `actor.email` is no longer in the response.
- [ ] The activity summaries chart iterates over `data`, which took over from `summaries`.

**Keys panel (Admin API)**

- [ ] The badge that marks a key as belonging to the Default Workspace no longer tests for a `null` `workspace_id`. In `2023-06-01`, that `null` appeared both for default-workspace keys and for keys scoped to the whole organization, and in `2026-10-21` the field is removed in favor of `scope`.
- [ ] The dashboard fetches the Default Workspace's ID by calling List Workspaces with `include_default=true` and choosing the one named `"Default"`.
- [ ] The badge appears when `scope.workspace_id` equals that ID.
- [ ] Keys whose `scope` is `{"type": "organization"}` are handled without a workspace ID, since they have none.

**Release**

- [ ] The dashboard has been tested against `2026-10-21`.
- [ ] The version switch and the field fixes go out in the same release.